**`disableRemoteControl` in Claude Code settings**

`disableRemoteControl` is a setting that stops any Claude Code session on a computer from connecting to Remote Control, the feature that shows a session on your other devices. It covers CLI sessions as well as sessions in the Claude Desktop Code tab. Set it to `true` in `~/.claude/settings.json`:

```json
{
  "disableRemoteControl": true
}
```

A session that was already connected when you saved the file can stay connected until you turn Remote Control off for that session.